**A refusal can survive the whole fallback chain**

Opting in to Claude API refusal fallbacks (beta) does not guarantee an answer. Claude Fable 5.2 may decline, and the model behind it may decline as well. That outcome shows up as a final `stop_reason` equal to `"refusal"`, meaning every model in the chain refused. To learn which model authored the returned message, consult the response's `model` field instead of assuming the requested one. In bash with jq, for a request sent with `fallbacks`:

```bash
if [ "$(echo "$response" | jq -r '.stop_reason')" = "refusal" ]; then
  echo "whole chain refused"
else
  echo "$response" | jq -r '.model'
fi
```